**Credentials that don't arrive on the new device**

Saved provider API keys, connector tokens, and sign-ins don't travel in the file that carries a Claude Desktop on third-party (3P) user's data to a new device. The same holds for environment variable values of the local MCP servers that the user added. All four remain on the old device when the move uses an export, the zip file turned on with `enabled` and `exportEnabled` under `claudeAiImport`. That zip is unencrypted and does carry any secret written into sessions, project files, or server arguments.